A student setting up Claude Code hits `Release verification failed for Claude Code` after running `claude install`. He can't tell whether to retry now, wait, or tell someone.

The value in parentheses answers that. The message means the release couldn't be confirmed as genuine and nothing was installed, and the parenthetical reason selects the next step:

* If it begins with `sidecar_fetch_`, he reruns the same command from his shell.
* If it is anything else, he leaves it for now and tries the same command later.

The rule is identical for `claude update`. Whichever reason appears, a message that shows up again should be reported as a problem, with the complete text included. He copies the whole line, version and reason intact, before retrying.